Agents, environments and memory stores for the self-hosted sandbox demos in anthropics/claude-quickstarts are described in files (`agents/*.md`, `environments/*.yaml`, `memory_stores/*.yaml`) and have to be created before a session can use them, with their IDs saved to `./claude-lock.json`. Claude has no terminal for a confirmation prompt when it follows the `CLAUDE.md` runbook, so it passes `--yes`. It can show the user the plan beforehand with `ant apply --dry-run .`. The command that creates everything, issued from the demo's own directory, is `ant apply --yes .`.